Group 8 of the setup interview in the `onboarding` skill of Anthropic's Claude for Manufacturing plugin is titled "Standards, clauses and approved suppliers". It gathers four things. The first is the standards the plant is certified to, such as ISO 9001, AS9100 or IATF 16949, each with its revision. The second is the standard quality clauses imposed on suppliers: material certs, first article inspection, PPAP submission level and right-of-access for audits. The third is standard commercial terms, covering payment, freight, packaging, liability and tooling ownership. The fourth is approved suppliers by commodity, for example bar stock, castings, black oxide and heat treat.